**Boxes that land in the wrong spot**

A furniture marketplace wants to outline each item in sellers' room photos. The developer asks Claude, through the Claude API, where the sofa is, then draws the returned rectangle on the original 3840x2160 px photo. Every rectangle is shifted and too small.

Claude reports bounding boxes and points as absolute pixel coordinates, measured on the image it actually processed after resizing. A 3840x2160 px photo becomes 2576x1449 px on Claude 4.7 and later models, and 1456x819 px on other models, so the numbers describe that smaller picture.

Two remedies exist. The developer can resize photos before sending them so they already fit the model's limits, or rescale the returned coordinates to match the original. Even when aligned, Claude's localization output is approximate, so the marketplace has sellers check each outline before it is published.